**I keep forgetting to bump the version in `server.json` before tagging a release. Can the GitHub Actions workflow fill it in from the tag?**

Yes. The example workflows for publishing to the MCP Registry (currently in preview) include an optional step for this, commented out by default. It goes before `./mcp-publisher publish`:

```yaml
- name: Set version in server.json
  run: |
    VERSION=${GITHUB_REF#refs/tags/v}
    jq --arg v "$VERSION" '.version = $v' server.json > server.tmp && mv server.tmp server.json
```

The first line strips the `refs/tags/v` prefix from `GITHUB_REF`, so pushing the tag `v1.0.0` yields `1.0.0`. Then `jq` writes that value into the `version` field, saving to `server.tmp`, which replaces `server.json`. In the examples the step sits between authentication and publishing.